"Agents can only be added at the start of direct messages." is a Slack notice, not a reply from Claude Tag. It appears when you mention `@Claude` in a DM you already have with someone else, and Claude doesn't respond. Slack adds an agent such as Claude to a DM only at the moment the DM is created, so the mention never reaches Claude. Because the rule belongs to Slack rather than to Claude's settings, a Claude admin can't change it.